A structured first draft in minutes, in place of several hours of drafting, is the result Elli Rader reports for proposals and statements of work (SOWs) at Blank Metal, where she is Chief Revenue Officer. Calls with prospects get support on both sides as well: competitive research is assembled ahead of time, and the conversation is later analyzed by a meeting processor skill. Rader listed all of these among the things her team has built into Claude Cowork.